Idle compaction is a Claude Code feature that summarizes a large conversation while it sits unused. Version 2.1.314 (October 30, 2026) brought it to VS Code and to Claude Desktop's Code tab: a conversation of 200K+ tokens left idle was summarized, and the summary was used on the next message if the prompt cache had expired. That release also widened where it ran, adding subscribers with telemetry turned off, and adding Bedrock, Vertex, Foundry and LLM gateways once the one-hour prompt cache is on.